**`DisableThread` in `anthropic.BetaToolRunnerParams`**

`DisableThread` switches off the message thread in which the Anthropic Go SDK's beta tool runner keeps its conversation by default. With `DisableThread: true`, the runner sends the whole history with every request instead. The field is set when the runner is created. It also decides whether two parameters may be edited: `System` and `Tools` can change during a run only if `DisableThread` is set.

```go
runner := client.Beta.Messages.NewToolRunner(tools, anthropic.BetaToolRunnerParams{
	BetaMessageNewParams: params,
	DisableThread:        true,
})
```